**Q: I assume that when coverage.inventoryFallback is set in a Claude Security run, part of my repo got dropped. Is that right?**

No, the fallback itself leaves nothing out. In the Claude Security plugin for Claude Code, a set `coverage.inventoryFallback` means the inventory's partition of the repository was not used, and the whole tree was read as one component instead of the matrix. The plugin's report spec describes that result as "complete, but coarser." The recorded reason is one of three values. `"incomplete-partition"` means the inventory's answer would have credited coverage it never named, such as a skip of the whole target, and the rejections are listed in `coverage.inventoryRejected`. `"inventory-failed"` means it did not answer. `"empty-partition"` means it answered with nothing.